Mei, a QA engineer, is tidying a project folder and finds three rule files whose titles look inconsistent. She wants to know which to rename and what to aim for.

The files belong to the hookify plugin in anthropics/claude-plugins-official, where each rule is a markdown file named `.claude/hookify.{descriptive-name}.local.md`. Its writing-hookify-rules skill gives three bad names, each with a reason:

- `hookify.rule1.local.md` is not descriptive.
- `hookify.md` is missing .local.
- `danger.local.md` is missing the hookify prefix.

It also gives four good names: `hookify.dangerous-rm.local.md`, `hookify.console-log.local.md`, `hookify.require-tests.local.md` and `hookify.sensitive-files.local.md`. Each one has the prefix, a middle part that says what the rule concerns, and the `.local.md` ending. If Mei's `danger.local.md` deals with dangerous rm commands, `hookify.dangerous-rm.local.md` is the fitting replacement.